# Decision guide: a Binder Gauntlet batch job has failed or stalled

On Route B of Binder Gauntlet (Anthropic's anthropics/life-sciences repository), Claude Code runs each GPU step as a Kubernetes or Slurm job. One of the cluster guide's rules, "On failure, change something", sets the procedure: read the Job's status reason and the log tail, state in one line what went wrong and what will be different, then resubmit. The same command never goes back into the same failure. The guide's troubleshooting table helps pick the change.

**Is the Job's pod `Pending`, with the Job later ending `DeadlineExceeded`?** Likely causes are no free GPU of the selected kind, a node selector or toleration that matches no node, or an exhausted namespace quota. Run this while the pod is still `Pending` and read the Events section:

```
kubectl --context <ctx> -n <ns> describe pod <pod-name>
```

Then fix the selector or tolerations in `TOOLS.md`, the file recording tool calls and cluster settings, or wait for quota, or ask for fewer GPUs at once.

**Is the reason `OOMKilled`?** The container reached its host memory limit, which is separate from GPU memory. Raise the limit; alignment-based and diffusion-based predictors need more.

**Does the log show GPU out-of-memory?** Use smaller batches, or one predictor per job.

**Is the utility pod `Pending` with a volume event?** This is the small sleeping pod that mounts the work volume. Either the storage class does not support the requested access mode, or a ReadWriteOnce volume is attached to another node. `describe pvc` and `describe pod` say which.

**Does Slurm's `sacct` show `TIMEOUT` or `OUT_OF_MEMORY`?** `--time` or `--mem` was too small for the batch. Time one small batch first, size from that, and split the batch.